The day-shift supervisor at a job shop has nobody available to set up automation this quarter. She wonders whether the daily production report is still worth having if she must ask for it herself.

The scheduling document of Claude for Manufacturing, a plugin in Anthropic's claude-plugins-official repository, calls a person a legitimate trigger for the morning report and says this is where most plants will start. Saying "morning report" at 6:15am produces the same artifact as a run started by a scheduler.

By the document's account, asking costs the supervisor two minutes rather than the ninety typically spent assembling the report by hand. A person is one of three triggers it names. The other two are Claude Code's own scheduling, where that is available to the customer, and an operating-system scheduler such as cron.